An engineer at an online bookstore has deployed a self-hosted Claude Managed Agents server for a catalog-cleanup agent. He assumes he must now build something to execute the agent's shell commands, and he sketches a function that starts up when the server sends it a notification.

He may need nothing. The quickstart stack creates an environment and runs its workers, the processes that execute tools such as `bash`. The Helm charts for Kubernetes do the same, so running his own workers is optional.

If he does want his own, they run as they do for self-hosted sandboxes, with the same `ant beta:worker` commands and SDK workers. His notification design is the one exception: workers triggered by webhooks don't work here, because a self-hosted server sends no webhooks.